**Q: New to this. We use custom fields on our ActiveCampaign contacts. Does the Claude connector have anything for those, and are there tools listed that aren't about tags or lists?**

The ActiveCampaign connector's listing in the Claude marketplace names two tools for contact custom fields: `list_contact_custom_fields` and `get_contact_custom_field`. It also names `get_profile` and `is_phone_only_contacts_enabled`, which are the first two entries in its tool list. These four appear alongside the connector's contact, tag, and list tools, such as `get_contact`, `list_tags`, and `list_lists`. The listing supplies only the names of these tools, so it does not spell out their inputs or what each one returns.